**Q: My skill has about 600 files and comes to 45 MB unpacked. I read that Claude Code caps skills saved to a Claude account at 200 files and 30 MB. Do I have to trim it?**

No, your skill fits within the newer limits. Claude Code 2.1.361 (January 6, 2027) improved saving skills to your Claude account from `/skills`: a skill can now have up to 2,000 files and 100 MB unpacked. The figures you read, 200 files and 30 MB, were the limits before that release.

At 600 files and 45 MB, you're under both the file count and the unpacked size. Run `claude --version` to confirm that you have 2.1.361 or later, then save the skill from `/skills`.